A developer running a tutoring app for chemistry students turned on thinking, the feature in which Claude reasons through a problem before answering, and then searched her cost spreadsheet for a "reasoning" rate to add. She also wondered whether the short recap of the reasoning shown to students added a fee.

The Claude API has no separate price for thinking. Every token Claude spends reasoning is billed as an output token at the model's normal output rate, and this holds whether or not the response displays that reasoning. Writing the summary of the thinking carries no charge.

Her spreadsheet needs no new rate column. She multiplies `usage.output_tokens`, which already includes the full thinking, by the model's output price. If she wants to see how much of that went to reasoning, `usage.output_tokens_details.thinking_tokens` gives that share.